**IP Allowlist API: availability**

The IP Allowlist API, part of the Claude API, is in beta. It includes the Replace IP Allowlist endpoint (`POST /v1/organizations/ip_allowlist`), which overwrites the list of IP ranges an organization allows. Two kinds of organization can use it: Claude Enterprise organizations and Claude Console organizations. Organizations that are managed through a cloud provider do not have access to it.